**Tag value "C++ tools" in cURL versus the `ant` CLI**

*Same project tag filter, two tools. Do I escape `C++ tools` the same way in both?*

Escape it for cURL only. With the Usage and Cost Analytics API's project tag parameters (beta, header `analytics-usage-cost-2026-08-24`), the `ant` CLI and the SDK encode keys and values themselves, so hand them `C++ tools` unchanged.

A URL you write yourself needs manual URL-encoding for any value with spaces or other special characters, such as `+` or `&`:

```
tags[claude_project][team][]=C%2B%2B%20tools
```

In a hand-written key, encode a `+` or `=`. Also pass cURL the `-g` option so that it sends the square brackets as written. Either way the filter's key and value end up in the URL, where request logs can record them.